**Decision guide: matching an scvi-tools error to its fix**

Anthropic's bio-research plugin, kept in the GitHub repository anthropics/knowledge-work-plugins, includes a skill for scvi-tools, and that skill's `environment_setup.md` reference lists four known compatibility issues. Each one pairs a symptom with the versions it affects and a remedy, so the way to use the list is to start from the symptom.

*Is `setup_anndata` not found?* The reference ties this to scvi-tools versions below 1.0. The 1.x release introduced breaking changes, and in the current API each model has its own setup method, such as `scvi.model.SCVI.setup_anndata`. The remedy is to move to scvi-tools 1.0 or later.

*Are you seeing MuData errors?* MuData is the data object that the MultiVI model uses, and the `mudata` package supports multiome work. Errors of this kind are attributed to mudata versions below 0.2, and the fix is:

```bash
pip install mudata>=0.2.0
```

*Is there a CUDA version mismatch?* This is the one entry that the reference marks as affecting "Any" version. The solution is to reinstall PyTorch for the CUDA version that your machine has. You can find that version with `nvidia-smi` and `nvcc --version`.

*Are the problems related to numpy 2.0?* The reference associates these with early 2024 builds and resolves them by holding numpy below version 2.0:

```bash
pip install numpy<2.0
```

The fixes point in different directions. Two of them raise a version (scvi-tools and mudata), one caps a version (numpy), and one reinstalls a package to suit the local CUDA setup (PyTorch).